**Every call to Claude Sonnet 4.5 fails for me, even "Hello". A friend says that the same model still answers for her. How can both be true?**

Retirement is decided per platform. Claude Sonnet 4.5 is retired on Anthropic-operated platforms, and all Claude API requests to a retired model fail, whatever the prompt contains. Changing the request won't help there; you need a different model.

Partner-operated platforms set their own retirement schedules, so if your friend reaches Claude through one of those, her dates can differ from yours. Check the model's status for the platform that you actually call. One caution when picking a successor: the recommended replacement for Claude Sonnet 4.5 doesn't accept a prefill (an `assistant` message placed last in `messages`).